# Annotated Quotations on the Snowflake and Anthropic Partnership

Four statements from Anthropic's Snowflake case study follow, each with a note. Cortex AI is the Snowflake platform that customers can use to interact with their data.

**Arun Agarwal, Lead Product Marketing Manager for Cortex AI, Snowflake:** "Anthropic's Claude models are raising the industry bar for intelligence."
*Note:* Agarwal went on to name one model, Claude 3.5 Sonnet, which he said impressed Snowflake with advanced reasoning capabilities, strong knowledge retention and high coding proficiency.

**Christian Kleinerman, EVP of Product, Snowflake:** "Our partnership with Anthropic represents a massive leap forward..."
*Note:* His point was about location. Anthropic's models are brought to enterprise data in the place it already lives, inside the AI Data Cloud's security and governance boundaries.

**Harshal Pimpalkhute, Principal Product Manager for Cortex AI, Snowflake:** "By combining Claude's reasoning, planning, and problem-solving with Snowflake's platform trusted by over 10,000 organizations worldwide, enterprises can unlock their data's potential with Cortex Agents and large-scale data processing."
*Note:* This statement names Cortex Agents and gives Snowflake's scale as over 10,000 organizations.

**Jason Davis, CEO and Co-Founder, Simon Data:** "Gaining access to Anthropic's industry-leading Claude 3.5 models within Snowflake Cortex AI empowers us to more quickly unlock value for our shared clients in a way that is secure and governed."
*Note:* Davis speaks from outside Snowflake. Simon Data is a composable customer data platform (CDP) provider, and it used Claude to find previously hidden patterns and relationships in its data under strict governance standards.